**Does `/post` in the JuzPost plugin schedule my post the moment I give it a brief?**

No, a confirmation comes first. The `/post` command in the JuzPost - Social Media Scheduler plugin for Claude drafts and schedules one social media post with JuzPost from a short brief, with confirmation before the post is scheduled. The order is a short brief, then a draft, then confirmation, then scheduling. The command is described as handling a single post. To see what is already scheduled, the plugin has a second command, `/queue`, which shows the JuzPost queue of scheduled, failed and draft posts.